A university student weighing a career in marketing asks a mentor how the job might change. The mentor cites Austin Lau, a growth marketer at Anthropic, who sees the role evolving rapidly. In a January 26, 2026 Anthropic article, Lau said, "I think growth marketing is going the way of almost like a product manager." His reason was that growth marketers are now able both to execute campaigns and to build products that help them hit their targets. Lau spoke from experience: without having written code before, he used Claude Code to build a Figma plugin for ad variations and a Google Ads copy workflow. The comparison to product management is his own view of where the work is heading.